# Memo: candidate models for our chart-reading feature

To: product team. We plan to run the feature as an agent on Claude Managed Agents. Anthropic tested that platform's standard cloud sandbox on Chartography, Surge AI's complete set of 100 chart questions, so I used those results to build a shortlist.

| Model alone | Effort | Score | Cost per chart |
| --- | --- | --- | --- |
| Claude Opus 5.5 | `low` | 68.7 | about $0.03 USD |
| Claude Fable 5.1 | `low` | 62.5 | $0.15 USD |
| Claude Opus 5 | `low` | 49 | $0.16 USD |

At `low` effort, Claude Opus 5.5 led on both accuracy and price, so it is my starting candidate. The accuracy alternative is Claude Fable 5.1 at `high`, its default. Three runs on October 7, 2026, under the same implementation and platform settings as the Opus 5.5 runs, gave 82, 79 and 79, averaging 80.0. Fable 5.1's earlier runs, on August 24, 2026, included six attempts that scored 0 after hitting the 15-minute session cap, and Claude Opus 5 answered two charts per run after a safety refusal.

Our traffic pattern affects the price. The costs assume that each chart's first request reads the agent's shared system prompt and tools from the prompt cache, as happens when another session of the same agent ran in the previous 5 minutes. An isolated chart adds about $0.03 USD on Opus 5 or Opus 5.5 and about $0.12 USD on Fable 5.1. Sandbox time is excluded; it added under 1% in the August 2026 runs.

Please do not set these scores beside the public leaderboard (here Claude Sonnet 4.6 graded and tools were on) or the Opus 5.5 system card (another grader, `max` effort). Run-to-run spread reached 10 points.